Larger companies depend on HR teams to hear from their people, and most small businesses served by one community lender have no such team. To give those owners something they can act on, worker survey responses are packaged, with names stripped out, into feedback loops about retention and satisfaction. The lender doing this is Pacific Community Ventures, as described in an Anthropic case study of its Claude-powered voice survey tool, AIKKA.